**Q: We label our Claude Enterprise projects with tags and I'd like a script to keep them current. What does the key need, and will it skip people's private projects?**

It won't skip them. Both project tag scopes on an Enterprise Admin API key work on projects throughout your organization, and that includes private ones.

`read:project_tags` lets the script see which tags your organization has, the list of values for each tag, and the tags that are set on each project. `write:project_tags` lets it add values to a tag's list and set or remove the tags on a project. Select both if the script reads before it writes. The Admin API for project tags is in beta.